An org on zero data retention cannot use `claude-fable-5`, since the model needs 30-day data retention on the org. That condition matters for anyone setting up the finance assistant demo that runs its agent on this model, the copilot-kit-ag-ui quickstart in anthropics/claude-quickstarts. Besides the retention setting, that quickstart asks for an account with the Managed Agents beta and one way to authenticate, either the `ANTHROPIC_API_KEY` variable or an `ant auth login` profile.